Claude Opus 5.5 and Claude Opus 5.6 have matching prices on the Claude API: $4.00 USD for a million input tokens and $20.00 USD for a million output tokens. Because of that match, a cost estimate worked out on Opus 5.5 is usable as a guide for Opus 5.6. It remains only a guide, however, since the two models can produce different token counts, and the bill is the token count multiplied by the rate.